**Q: I already pay for Claude Max, and I've been meaning to build a little side project on the Claude API. I assumed the subscription has nothing to do with the API, so I'd need to buy credits separately. Right?**

Not necessarily. Claude Max includes monthly API credits, and so do the Claude Ultra and Claude Team plans. As a Max subscriber, you can claim those credits and use them to get started with the Claude API instead of purchasing credits first.

These credits are a benefit of those plans. The Claude API itself has no free tier, and new accounts include no free credits. A developer without one of the three plans can buy credits on the Claude Console's Billing page (`platform.claude.com/spending/billing`), starting at $5 USD.